The Files API and the Skills API were recorded as generally available (GA) in version 1.25.0 of the Anthropic CLI (`ant`), released on 2026-08-19. That version also added the computer use and browser use toolsets. Version 1.28.0, released on 2026-08-27, then switched the beta files and skills namespaces to the GA shapes and dropped their dated beta header pins.